Tracing in the Anthropic CLI (`ant`) stays off until it is configured, so no spans leave the tool by default. The 1.41.0 release of 2026-10-14 brought native OpenTelemetry tracing and tied it to the environment. To get spans exported, set `OTEL_EXPORTER_OTLP_TRACES_ENDPOINT` or `OTEL_EXPORTER_OTLP_ENDPOINT`. One of the two variables is enough.